When a tool on a remote MCP server returns a file to Claude, the simplest fetch retrieves the entire file at once. Claude can also download it piece by piece, or resume an interrupted download where the previous request ended. Those two behaviors depend on one setting in the download target that the connector lists under `_meta["io.modelcontextprotocol/files"].downloads`. The setting is the `credentials` field, with this value:

```json
"credentials": "omit"
```

File downloads rely on the experimental `io.modelcontextprotocol/files` MCP extension, so breaking changes are expected.